**Q: Should I paste my tool definitions into the system prompt along with the bot's persona, so Claude knows about them?**

Keep them apart, because the Claude API request has a parameter for each. The identity prompt, which describes who the assistant is, goes in `system`, and the list of tool definitions goes in `tools`. The conversation history goes in `messages`. With the Anthropic Python SDK, the chatbot in Anthropic's customer support agent guide makes this call:

```python
from anthropic import Anthropic

client = Anthropic()

response = client.messages.create(
    model=MODEL,
    system=IDENTITY,
    max_tokens=max_tokens,
    messages=messages,
    tools=TOOLS,
)
```

In that example, `MODEL` is `"claude-opus-5-6"`, `IDENTITY` is the identity prompt, and `TOOLS` contains the `get_quote` definition. The chatbot passes `max_tokens=2048` for these calls, both the initial one and the follow-up after a tool result.